**`v1alpha1` API of the GKE Agent Sandbox add-on**

`v1alpha1` is the Agent Sandbox add-on API that an install of self-hosted Claude Managed Agents uses on Google Kubernetes Engine (GKE) versions before 1.36.3-gke.1767000. While an install is on this API, an automatic GKE upgrade can break its sandboxes, the pods where agents' shell and file tools run. The add-on itself requires GKE 1.35.2-gke.1269000 at minimum. Release 0.16.0 of the self-hosted stack carries its own rule: keep the cluster on GKE 1.35 and hold automatic upgrades, since GKE cannot take a cluster back to an earlier minor version.